**By step 30 of my coding agent, each request to Claude is enormous. Won't the token budget I gave it vanish faster and faster as the transcript grows?**

It won't accelerate for that reason. With task budgets (a beta Claude API feature, enabled with the header `task-budgets-2026-03-13` on supported models including `claude-sonnet-5-6`), the countdown drops only for new material. In an agentic loop your client sends the entire conversation each time, so the payload gets bigger with every step. The budget ignores that repetition and subtracts two things: tokens Claude generates in the current request, and content it hasn't seen before, such as the latest tool result. Step 30 therefore costs whatever step 30 adds. A client-side counter that sums full payloads will disagree with the figure Claude is tracking.